Each week the developer of a home-brewing advice agent bans another forum that gave bad sanitizing tips, and each week similar text shows up again from somewhere new.

She is using `blocked_domains` (Java and PHP: `blockedDomains`; C# and Go: `BlockedDomains`) on the web tools of Claude Managed Agents (beta). That list blocks the hosts she names and their subdomains, and no other host. A web archive, a cache, a mirror, or a related domain that she never listed can still deliver the same content, so the blocklist should not be relied on for security.

The setting that fits is `allowed_domains`, an allowlist of hosts she trusts. On `web_fetch`, she names the brewing references the agent has to open. On `web_search`, she names the sites she wants results from. An unlisted mirror then falls outside the list without her having to discover it first.